When a season ends, a youth-soccer league tool no longer runs agent sessions for that season's volunteer coaches. Its Go developer has been tracking retired login stores with a "done" column in a spreadsheet and wants to retire them on the platform too.

Claude Managed Agents keeps MCP server credentials in vaults, and a vault can be archived. The Go SDK exposes this in its beta namespace as `client.Beta.Vaults.Archive`:

```go
_, err = client.Beta.Vaults.Archive(ctx, vault.ID, anthropic.BetaVaultArchiveParams{})
if err != nil {
    panic(err)
}
```

The call takes three arguments: the context, the vault's ID as a positional value, and an `anthropic.BetaVaultArchiveParams` struct, which is passed empty here. The ID is the one returned by `client.Beta.Vaults.New`, so the league tool needs to have saved it for each coach. The call returns a result and an error, and this snippet checks only the error.